Between fishing charters, a boat captain's daughter tunes the Claude-powered tide-and-catch assistant on their booking site. Sessions get cut short whenever a boat comes in, and her record of progress lives in a chat window she keeps closing.

Eval hill-climbing (run the eval, change the app, run again) keeps its state on disk, because the loop spans several rounds and possibly several sessions. A fresh start uses this default tree:

```
.claude/hillclimb/<flow>/
  _state.json
  metrics.md
  narrative.md
  trajectory/
  baseline/
  v1/
  v2/
```

Three files sit at the top, followed by a `trajectory/` folder, a `baseline/` folder for the starting run, and one numbered folder per round. With this in place, an interruption does not erase the loop's progress, and she can see the history of what was tried.